`AllowedCaller::DIRECT->value` is what to compare against when reading `allowedCallers` back in v1 of the Claude PHP SDK, the release for API version `2026-10-21`. Because v1 stores a passed enum case as its value, comparing the property with the case itself evaluates to false without throwing.

```php
$tool = CodeExecutionTool20250825::with(allowedCallers: [AllowedCaller::DIRECT]);

// Before
in_array(AllowedCaller::DIRECT, $tool->allowedCallers, true);

// After
in_array(AllowedCaller::DIRECT->value, $tool->allowedCallers, true);
```